**Q: Cowork Agent toggle: which activity types, and do they include old and new values?**

The Claude API's compliance activities feed (`GET /v1/compliance/activities`) uses two types for it. `org_cowork_agent_enabled` (object `OrgCoworkAgentEnabled`) records that the organization's Cowork Agent was enabled, and `org_cowork_agent_disabled` (object `OrgCoworkAgentDisabled`) records that it was disabled. Both carry `previous_value` and `current_value`. Each of those fields is an optional boolean that can also be null, so your code should allow for `true`, `false`, null, or no field at all. The activities also have `type` and `actor`, plus the optional `id`, `created_at`, `organization_id` and `organization_uuid` fields.